Before anyone touches live customer records, a CRM consultant wants his client's pilot group to try Claude Desktop against the test copy of their Salesforce data. The Salesforce plugin and hosted MCP server can be pointed at a sandbox org with three adjustments.

First, the org preparation happens in the sandbox itself: the Salesforce admin registers Claude Desktop as an agent in the Headless Toolkit App, copies the **Consumer Key** and activates the **Salesforce** MCP server there. A sandbox doesn't need the usage-based billing that Salesforce requires for production.

Second, the `salesforce` managed MCP server entry gets the sandbox's login URL as its authorization server, for example `["https://test.salesforce.com"]`.

Third, the entry's URL changes to the sandbox address:

```
https://api.salesforce.com/platform/mcp/v1/sandbox/platform/headless
```

The client ID in the entry is the Consumer Key copied from the sandbox.